# Troubleshooting: A Delete Skill Version Call Does Not Succeed

This entry covers the Claude API's beta Delete Skill Version endpoint, which deletes a single version of a skill.

**The response has HTTP status 400.** Read `error.details.error_code` in the response body. Two codes are listed for this endpoint, `claude_code_key_creator_not_member` and `organization_on_hold`, and both come with status 400, so the status alone does not tell them apart. The general HTTP errors that any method can return are also possible.

**You are unsure what belongs in `version`.** Look at the beta headers on the request. Without the `skills-2025-10-02` beta header, the `version` path parameter takes a version ID. With that header, versions are addressed by Unix epoch timestamp, for example "1759178010641129". If the header was added or removed while the stored value stayed the same, update the value to match.

**The call goes through Google Cloud (Anthropic managed).** Compare your request with this one:

```bash
curl https://claude.googleapis.com/v1/projects/$ANTHROPIC_GOOGLE_CLOUD_PROJECT/locations/global/workspaces/$ANTHROPIC_GOOGLE_CLOUD_WORKSPACE_ID/invoke/v1/skills/$SKILL_ID/versions/$VERSION \
    -X DELETE \
    -H 'anthropic-version: 2026-10-21' \
    -H "Authorization: Bearer $(gcloud auth application-default print-access-token)"
```

Check that the project and the workspace ID both appear in the URL, that the location segment reads `locations/global`, and that `invoke` comes before `/v1/skills`. The bearer token here is the access token printed by `gcloud auth application-default print-access-token`.